A backend developer set an API key in her shell months ago for a scripting job and forgot about it. Now Claude Code refuses to publish an artifact, showing `Artifacts need a claude.ai login`, and the message mentions `ANTHROPIC_API_KEY` by name.

Artifact publishes and reads in Claude Code need a claude.ai login that the session can use. When the message names a credential that takes precedence, that credential has to go first. It may be the `ANTHROPIC_API_KEY` variable, an `apiKeyHelper` setting, or a Console key saved by a previous `/login`.

The order matters here. She removes the named credential in the way the message describes, and only then runs `/login`, where she selects **Claude account with subscription**.